**`CLAUDE_CODE_FORK_SUBAGENT=1` in non-interactive sessions**

`CLAUDE_CODE_FORK_SUBAGENT=1` is a Claude Code environment variable setting whose reach grew in version 2.1.121 (April 28, 2026). That release made it work in non-interactive sessions, which here means sessions run through the SDK and sessions started with `claude -p`.

```
CLAUDE_CODE_FORK_SUBAGENT=1 claude -p
```